**Q: I have PowerShell 7 installed, yet an older Claude Code build gives me "Couldn't start the session — EUNKNOWN: unknown error, uv_spawn". Shouldn't PowerShell 7 cover it?**

Not before v2.1.212. Those versions started the background service on Windows only through Windows PowerShell 5.1, so any machine whose Group Policy blocked 5.1 failed with that message even when PowerShell 7 was present. Upgrading Claude Code to v2.1.212 or later fixes it.

If you have to stay on an earlier version, open a separate terminal and run this first:

```sh
claude daemon run
```

Then start the background session again. The command runs the background service in that terminal's foreground, so the service lasts only while the terminal stays open.